**Q: Our Bedrock code calls Claude through Converse. Can we add tool search to it?**

Not through Converse. On Amazon Bedrock's `bedrock-runtime` endpoint, Claude's tool search server-side tool works only with the InvokeModel API, so the requests that need it have to move to InvokeModel. The tool itself is generally available on Bedrock, as it is on the first-party Claude API, Claude Platform on AWS, Google Cloud Vertex AI and Microsoft Foundry. The InvokeModel limit applies to models such as Claude Fable 5.2 and Claude Mythos 5.2, which Bedrock serves on `bedrock-runtime` only.